Priya does the books for a dozen small businesses at an accounting firm. Several clients run their spending through Ramp while their ledgers live in QuickBooks Online or Xero, and she is tired of switching windows to compare what was spent with what was booked.

NumbersGame Ramp, also written Numbers Game – Ramp, is a plugin listed on the Claude marketplace for this kind of work. It lets accounting firms read each client's Ramp business in Claude, next to that client's QuickBooks Online or Xero books. The listing sums it up as "Read your clients' Ramp spend next to their books." Priya can add it from the listing's Add to Claude button. Her firm needs a Numbers Game account with the Ramp integration switched on, and a Ramp business connected to a company.